**Q: A teammate's code has `new AnthropicVertex()` with nothing inside the parentheses. How does it know which Google Cloud project and region to use, or who we are?**

It gets that information from the environment. In `@anthropic-ai/vertex-sdk`, the TypeScript/JavaScript library for using Claude through Google Vertex AI, a client created with no arguments reads two environment variables: `CLOUD_ML_REGION` and `ANTHROPIC_VERTEX_PROJECT_ID`. In addition, it goes through the standard `google-auth-library` flow for authentication.

```js
import { AnthropicVertex } from '@anthropic-ai/vertex-sdk';

// Reads CLOUD_ML_REGION and ANTHROPIC_VERTEX_PROJECT_ID
const client = new AnthropicVertex();
```

To see what your teammate's client is pointed at, check the values of those two variables wherever the code runs.